# How to run a sensitive task with Claude Tag in a private channel

Claude Tag lets a group ask Claude for help inside a channel by tagging `@Claude`. This exercise takes about 10 minutes and needs a private channel that you are already in.

**1. Choose the task.** Pick something recurring that belongs with a limited group. Good candidates come from finance, legal work, people matters or a customer escalation that carries confidential detail. A private channel suits this work because its boundary applies to Claude the way it applies to people.

**2. Add Claude if it is missing.** When Claude is not yet a member of the private channel, run this command there:

```
/invite @Claude
```

Skip the step if Claude has already been added.

**3. Check what Claude can reach.** Before handing over the task, post this question in the channel:

```
@Claude what can you access from this channel?
```

Asking first lets you see Claude's access from that channel before any sensitive work starts.

**4. Run the task.** Make the request in the same private channel.

**5. Confirm the result.** The exercise is done when two things are true. First, the reply can be seen only in that channel, since Claude's replies in a private channel are shown to its members and nobody else. Second, the reply uses only what that channel holds.